Two things go into the request body when a developer creates a Claude Managed Agents environment over HTTP (beta `managed-agents-2026-04-01`): a label and a configuration. The label, such as `restricted-env`, is the `name` field. The configuration states that the environment is a cloud one and what it may reach on the network, through `config.type` set to `"cloud"` and `config.networking`. The destination is `POST /v1/environments`.

```json
{
  "name": "restricted-env",
  "config": {
    "type": "cloud",
    "networking": {
      "type": "limited",
      "allow_package_managers": true,
      "allow_mcp_servers": true,
      "allowed_hosts": ["api.example.com"]
    }
  }
}
```